# Worked example: adding `deploymentMode` to Claude Desktop on Linux

An administrator wants to add `deploymentMode`, the key that restricts a device to third-party (`3p`) or standard (`1p`) Claude Desktop, to `/etc/claude-desktop/managed-settings.json` on three Linux machines. The key requires Claude Desktop 4.16336.0 or later, and all three machines run an earlier version, which treats it as an unrecognized key. Here is what would happen on each if the file changed today.

**Machine A** gets a file that contains only `deploymentMode`. Claude Desktop turns off the settings it had from the in-app configuration window, the Enterprise Admin Console, or a bootstrap server. The connection is one of those settings.

**Machine B** already has `disableAutoUpdates` in its file. That key is an app-behavior key, and a file with an unrecognized key plus nothing except app-behavior keys produces the same result as on Machine A: the settings from those three sources, including the connection, are switched off.

**Machine C** has a file that sets a connection, and the machine uses the Enterprise Admin Console. The file continues to apply. At the next launch, however, the machine falls back to the settings in the file. Any feature that depends on Claude Desktop reading all of the file's keys, automatic deletion of idle sessions being one, can remain off.

**The plan that avoids all three outcomes** handles each machine in two steps:

1. Update Claude Desktop on the machine to 4.16336.0 or later.
2. Add `deploymentMode` to that machine's file only after the update.

The same order applies to any managed key that a device's version does not recognize, on Windows and macOS as well as Linux, although each platform reacts to an unknown key differently.